# Prompt review: "Let's have the triage agent write a full memo"

**Change under review.** An issue-triage agent on Claude Sonnet 5 currently ends with this instruction, plus "Be concise.":

```
4. Finish with exactly two lines: LABEL: <one of: bug-confirmed, needs-more-info, duplicate-candidate, feature-request, upstream-issue, perf, ui-polish> SUMMARY: <one or two sentences for the engineering team>
```

The author wants to replace it with a memo of six headed sections (problem summary, evidence, duplicate check, recommended label, next steps, confidence) and add "Be thorough and explicit."

**Comment 1: this is costly.** Anthropic tested these formats on a 20-issue triage job on Claude Sonnet 5 in August 2026, with prompt caching on and three runs per format. The memo produced six times the output tokens of the two-line answer.

**Comment 2: consider going shorter instead.** The same test included this variant:

```
4. Finish with exactly one line in this form: DECISION | LABEL | REASON where DECISION is one of: triage-now, needs-info, close-duplicate; LABEL is one of: bug-confirmed, needs-more-info, duplicate-candidate, feature-request, upstream-issue, perf, ui-polish; REASON is one clause under 15 words. Output nothing after that line.
```

It used 39% fewer output tokens than the two-line format and cost 13% less per run at list prices. The memo cost 2.8 times as much as this one-line answer.

**Comment 3: read the token counts correctly.** Output tokens include thinking tokens as well as the final answer. The test requests carried no thinking setting, so Claude Sonnet 5 ran at its default, and about half of its responses included thinking. The ratios above therefore compare total output per format, not just the length of the final text.

**Verdict.** Changes requested. Name who will read the six sections. If a label and a short reason are enough, adopt the one-line format.